**We're pinned to `claude-sonnet-4-6`. Must we upgrade for tool loops with thinking?** *I heard only the newest Claude models handle this on the Messages API.*

No upgrade is needed, because `claude-sonnet-4-6` is on the supported list for the Messages API tool loop with thinking. By family, the list reads:

- **Sonnet:** `claude-sonnet-5-6`, `claude-sonnet-5-5`, `claude-sonnet-5`, `claude-sonnet-4-6`
- **Haiku:** `claude-haiku-5-5`, `claude-haiku-4-5-20251001`
- **Opus:** `claude-opus-5-6`, `claude-opus-5-5`, `claude-opus-5`, `claude-opus-4-8`, `claude-opus-4-7`, `claude-opus-4-6`, `claude-opus-4-5-20251101`
- **Fable:** `claude-fable-5-2`, `claude-fable-5-1`, `claude-fable-5`
- **Mythos:** `claude-mythos-5-2`, `claude-mythos-5-1`, `claude-mythos-5`, `claude-mythos-preview`

Two of those IDs carry a date suffix, `claude-haiku-4-5-20251001` and `claude-opus-4-5-20251101`.